**I figured the advisor was just a smarter subagent with a reserved name. Can the agent message `anthropic.advisor` like any other helper?**

It can't. Although each consultation runs as a thread named `anthropic.advisor`, the advisor in Claude Managed Agents (beta) is not a subagent, and the subagent tools skip it in both directions you might try:

* `list_agents` doesn't include the advisor in what it shows the agent.
* `send_to_agent`, the tool for sending a subagent a follow-up message, can't reach the advisor.

A subagent's thread stays available until you archive it, which is why follow-ups work there. An advisor thread is spawned by the platform, which also composes its input, and it terminates itself when the consultation completes. Avoid system prompts that tell the agent to look up or message the advisor through these tools.